The ElevenLabs <> Claude voice assistant script, `stream_voice_assistant_websocket.py` in Anthropic's claude-cookbooks repository, automatically skips MP3 chunks that fail to decode. It does so with a try-except pattern in its audio decoding logic. Skipping keeps errors out of the console but may leave brief gaps that are heard as pops or clicks. According to the cookbook, playback continues normally, the pops are usually imperceptible or minor, the WebSocket connection remains stable, and no functionality is lost.